On Amazon Bedrock, async tools cover ten Claude models through the Messages API: Claude Fable 5.1, Mythos 5.1, Fable 5, Mythos 5, Opus 5.5, Opus 5, Opus 4.8, Sonnet 5.5, Sonnet 5, and Haiku 5.5. With the feature, an application replies to a long-running tool call immediately and sends the outcome in a later message. Claude Fable 5.2, Claude Mythos 5.2, Claude Opus 5.6, and Claude Sonnet 5.6 are absent from this list. Amazon Bedrock (bedrock-runtime) is a separate offering with a model list of its own.